A tenant administrator considering a settings change in Claude for Government may want to know what it would mean for each organization in the tenant. The admin portal answers that question with a preview, which covers the effect of the change organization by organization. Previewing happens on the tenant-level Config page, and the administrator gets there by choosing **Settings > Config** while in the tenant view.